The Contact Center App Lifecycle and Context Switching use case, part of the Zoom plugin in Anthropic's knowledge-work-plugins repository, names three of the plugin's skills. Two are listed without conditions: `contact-center` and `zoom-apps-sdk`. The third, `zoom-oauth`, is conditional and is called for if backend identity mapping is required. The use case concerns Zoom Contact Center apps that keep in-progress work when agents switch engagements.